Avoiding repeated rounds of clarification starts with the opening message, which should state the desired result, its audience and its length. Pointing Claude to the relevant material helps as well: include just the necessary paragraphs when pasting text, and name the section to read when attaching a long file. In Claude for Government, these habits make a user's usage allowance go further.